**The second marker after a history rewrite**

The second marker, a `synthetic_marker` message generated by the endpoint, notes withheld content in a Compliance API local session transcript (Claude Enterprise). After a client rewrites its history mid-session, as in context compaction, a first marker appears and the transcript ordinarily proceeds with the client's new content. Withholding happens when two conditions hold: the organization's retention period is finite, and the new content includes assistant messages. The new content through its last assistant message is then hidden, while the user messages after it and the rest of the session remain.